**How to take a marketplace plugin's files out of Git LFS for Claude Desktop on 3P**

When a plugin marketplace repository keeps a plugin's file in Git Large File Storage (LFS), Claude Desktop on 3P installs a placeholder in place of that file. The **Plugins** page can then warn "Some plugin files couldn’t load". Any hook in the plugin that needs the file stops working, and this can let Claude take actions that the hook is meant to block.

Your own device is not a reliable test. If it fetched the marketplace with Claude Desktop 20.12914.0 or earlier, it can still hold the full file, so the plugin can run for you while it fails for other users.

1. **Confirm that LFS is involved.** On the git host's website, open the branch or commit that you use. Look through the `.gitattributes` files for `filter=lfs`.
2. **Ask the repository's owner to remove the `filter=lfs` lines.**
3. **Have the owner renormalize and commit.** In a clone that has the full files, the owner runs this command and then commits:

   ```bash
   git add --renormalize .
   ```

   Skipping the command leaves the placeholders in the repository.
4. **Update the pins.** Once the owner has pushed the commit, update any pinned commit. That includes the plugin's `sha` in `marketplace.json`, the catalog file that lists the marketplace's plugins.